Provisional mode is one of two choices that the `/claim-chart` skill in Anthropic's claude-for-legal repository offers when the litigation-legal practice profile, `CLAUDE.md`, still contains `[PLACEHOLDER]` markers. The other is running `/litigation-legal:cold-start-interview`, which takes about 2 minutes and configures the profile. If the user says "provisional", Claude is to build the chart on generic defaults: US jurisdiction, middle risk appetite, lawyer role and no practice-level playbook, working from the matter's pleadings and the elements as pleaded. The reviewer note and every row are tagged `[PROVISIONAL]`, and the output ends by recommending the cold-start interview.